**Does Claude Sheets work on my phone? And can I use it from Claude Code too?**

Your phone is covered, and Claude Code isn't. Claude Sheets, the spreadsheet built into Claude, runs on four platforms: web, desktop, Claude for iOS, and Claude for Android. It isn't available in Claude Code. Your plan matters too, because Claude Sheets is in beta on Pro, Max, Ultra, Team, and Enterprise plans. Team plans have it on by default. Enterprise plans have it off until it's turned on in Organization settings > Artifacts, so on an Enterprise plan that setting has to be on before you can use it on any of those platforms.